# Checklist before shipping an "attach a file" button

This checklist is for a product that lets users attach data for `claude-opus-5-6` to analyze with the code execution tool, a sandbox that the Claude API runs on the server. Code is for the Python SDK.

**1. The format is one the sandbox handles.** Its Python environment processes a variety of uploaded types, among them CSV, JSON, XML, Excel workbooks (.xlsx and .xls), JPEG, PNG, GIF and WebP images, and text files such as .txt, .md and .py.

**2. The file goes through the Files API first.** The upload call returns an object whose `id` you need next.

**3. The message points at the upload.** A `container_upload` content block in the user message carries the `file_id`.

**4. The tool is in the request.**

```python
from pathlib import Path
import anthropic

client = anthropic.Anthropic()
file_object = client.files.upload(file=Path("inventory.json"))

response = client.messages.create(
    model="claude-opus-5-6",
    max_tokens=4096,
    messages=[{
        "role": "user",
        "content": [
            {"type": "text", "text": "List items whose stock is below the reorder level"},
            {"type": "container_upload", "file_id": file_object.id},
        ],
    }],
    tools=[{"type": "code_execution_20250825", "name": "code_execution"}],
)
```

**5. The task needs nothing from the network.** The container has no internet access. Claude can't fetch a missing parser at runtime and is limited to the libraries that come pre-installed.

**6. One request can cover several steps.** Claude has Bash commands for shell work and file operations for creating, viewing and editing files. It judges whether executing code is useful and can combine the two freely, for example by viewing the file, writing a script and running it.